Quality and purchasing sit in different departments and work in different systems, and so a quality finding that automatically triggers a sourcing action "essentially never happens today." That claim comes from a skill in Anthropic's Claude for Manufacturing plugin whose chain exists for exactly this handoff. The skill, `supplier-escape-to-alternate-source`, describes its role within the plugin as the cross-area proof point.